**I'd love a quieter Claude Code screen at startup, basically just my prompt and the answer. What are my options?**

Use the `viewMode` setting, which chooses the transcript view that Claude Code starts in. It accepts three values:

* `"default"` is the normal transcript, with tool output truncated.
* `"verbose"` is the transcript with tool output in full.
* `"focus"` limits the view to your last prompt, a one-line summary of tool calls with edit diffstats, and the final response.

The third matches what you describe:

```json
{
  "viewMode": "focus"
}
```

In the terminal, focus view depends on the fullscreen renderer, the flicker-free alt-screen one. You can select that renderer by running `/tui fullscreen`.